**Q: Maintaining PHP and C# clients for the Claude API. What's the thinking budget field called in each, and does it survive on Claude 4.7?**

The field is `budget_tokens`, and several SDKs spell it their own way:

| SDK language | Name |
| --- | --- |
| Java, PHP | `budgetTokens` |
| C#, Go | `BudgetTokens` |

So look for `budgetTokens` in the PHP client and `BudgetTokens` in the C# one. The spelling makes no difference to the result: Claude 4.7 and later models return a 400 error whichever name your code uses. Take the field out of both clients, switch from extended thinking to adaptive thinking, and set thinking depth with effort, which is the recommended setup on Claude 4.6 and later.